Mei builds a tutoring product in Rust and wants one place per course for an agent's remembered notes. At the start of term she needs to set these up in code, and at the end she needs to shelve some and remove others.

Managed Agents memory stores are the objects that memories sit under, and the Anthropic Rust SDK manages them with the beta accessor `client.beta().memory_stores()`. `create(MemoryStoreCreateParams)` calls `POST /v1/memory_stores`, and `list(MemoryStoreListParams)` calls `GET /v1/memory_stores`. For one store, `retrieve`, `update` and `delete` send GET, POST and DELETE to `/v1/memory_stores/{memory_store_id}`, while `archive` calls `POST /v1/memory_stores/{memory_store_id}/archive`.

```rust
// params: MemoryStoreCreateParams
client.beta().memory_stores().create(params).await
```

Awaiting `create`, `retrieve`, `update` or `archive` yields `BetaManagedAgentsMemoryStore`. The exceptions are `list`, which yields `Page<BetaManagedAgentsMemoryStore>`, and `delete`, which yields `BetaManagedAgentsDeletedMemoryStore`.